`chatAdvancedFileAnalysisEnabled` is a managed configuration key for third-party (3P) deployments of Claude Desktop. It lets Claude analyze attached files, such as spreadsheets and presentations, by running code in a sandbox scoped to the session's attachments. The name arrived in v1.14271.0 on 2026-06-18 as a breaking change, replacing `chatCodeExecutionEnabled`, which v1.13576.0 had added on 2026-06-16. The setting remained off by default after the rename, and any managed configuration that set the old key had to be updated.